A help desk technician gets a ticket from a marketing designer: Claude says in a chat that it can't open the poster design she made yesterday in another session, yet a colleague reopened an older design of his own from a task this morning.

Both use Claude Desktop on third-party (3P), and the technician checks `disabledBuiltinTools`, the setting that lists the built-in tools an administrator has turned off. It contains `mcp__session_info__list_sessions`. While that setting lists either `mcp__session_info__list_sessions` or `mcp__session_info__read_transcript`, Claude can't open, in a chat, the live artifacts, designs, and slide decks that other sessions made on the device.

The restriction covers chats only. In a task, Claude can still open those items, which explains the colleague's success. The designer can start a task and ask Claude for the poster there, with no configuration change.